Thesis-tracker, a skill in the equity-research plugin of Anthropic's anthropics/financial-services repository, handles an existing investment thesis differently from a new one. A new thesis is built by filling in fields such as company, position and key risks. When the thesis already exists and is being updated, the skill instead tells Claude to ask the user for the new data point or development.